**Optional tool definition properties in the Claude API**

Tool definition properties include a set of optional fields available on any single tool definition in the `tools` parameter. Four of them are `cache_control`, `strict`, `defer_loading` and `allowed_callers`, and the full set is not limited to these. Client toolsets (computer use and browser use, each one entry declaring fixed member tools) follow their own arrangement: `cache_control` and `allowed_callers` sit on the entry, and `defer_loading` is set for each member.